**Q: Mercury plugin for Claude: treasury and investments are covered too, correct?**

Correct. The Mercury plugin in the Claude marketplace, which connects a Mercury account to Claude, lists two tools for each. The treasury tools are `getTreasury` and `getTreasuryTransactions`, and the investment tools are `getInvest` and `getInvestActivity`. They sit in the same tool list as the plugin's tools for accounts, transactions, cards and invoices. When you ask Claude about treasury or investment data, the listing's warning applies: AI-generated responses and suggested actions may vary and are not guaranteed, and you should review outputs before taking action.